To find out how much each Claude Platform workspace consumes and what it costs, query the Usage and Cost Analytics API. Suppose an organization splits its Claude API traffic among several workspaces and also sends some requests through its default workspace. The figures for the default workspace appear under its own `wrkspc_` ID, so they can be identified in the same way as those of the workspaces that the organization created. Anthropic recommends this API for ongoing monitoring of consumption at the workspace level.